Choosing whom to investigate comes before reading anyone's cap. For a Claude Enterprise organization, the choosing is done with spend data: the cost endpoint of the Usage and Cost Analytics API covers a date range you set and can break the total down per member. Once the members of interest are known, the remaining question is which limit governs each one. That answer comes from the Spend Limits API through `GET /v1/organizations/spend_limits/effective`, which needs an Enterprise Admin API key with the `read:spend_limits` scope.